Naming the variants is a prompting technique for a pattern consistency audit in Claude Cowork, where Claude looks for existing surfaces that solve a design problem. The user lists the forms that the pattern might take, such as chips, segmented controls, dropdowns and facets for a filter. Spelling them out widens Claude's search, since one design intent shows up under different names.